# How to retire the Claude Science desktop app from Windows PCs without losing work

Claude Science is now in Claude, and its standalone desktop app has closed. Access ended on December 16, 2026 (January 8, 2027 for Enterprise). The end of access doesn't delete saved work, but a wipe or a purge of the local folders does, so the order of these steps matters.

1. **Move the work.** Ask each member to add their work to Claude at claude.ai/move-claude-science. A wipe also removes whatever they could have added.
2. **Copy the rest.** Have them take any other files they need from the data folder.
3. **Find the install.** The program is installed per user in `%LOCALAPPDATA%\Programs\ClaudeScience`. Its entry appears in the signed-in user's **Settings > Apps > Installed apps** rather than machine-wide. Launch logs and state are in `%LOCALAPPDATA%\ClaudeScience`, and a sandbox state folder sits under `%LOCALAPPDATA%`.
4. **Uninstall.** Use Windows **Settings**, the uninstall entry's `QuietUninstallString`, or this command:

   ```
   claude-science uninstall
   ```

   Each of the three removes the program and sandbox state. The data directory, which holds the member's work, remains, and so does `%LOCALAPPDATA%\ClaudeScience`.
5. **Keep `--purge` out of the script.** `claude-science uninstall --purge` removes the program, but it also permanently deletes the member's data and `%LOCALAPPDATA%\ClaudeScience`. Add it only when you want the member's work deleted.

If you wipe a folder on a computer where the app is used again, the member must sign in again if signed out and redo any connectors or keys that were deleted or left unreadable.